**Decision guide: questions the build-connector skill has Claude answer**

When a business owner wants a tool linked to Claude, the build-connector skill in Anthropic's Small Business plugin sets out several checks. Each one can change the plan.

**Does a route already exist?** Claude checks the Claude connector directory and the MCP registry, then Zapier, then scheduled exports, and tells the owner what turned up before building. If a build follows, it is a Zapier connection. Writing custom code against the tool's REST API is not an option under the skill, which regards starting that way as worse than jumping straight into Zapier without checking.

**Does the owner's plan include API access?** Vendors frequently reserve API access for higher subscription tiers, and the skill says building against an API the owner cannot use is a wasted afternoon that "happens often." Claude asks first, as in the skill's example:

```
One thing before I build: ServiceTrade puts API access on Pro and above.
Which plan are you on?
```

Skipping the question risks a 403 from the token endpoint at test time.

**What kind of authentication does the system offer?** If it offers tokens or OAuth, Claude uses them, for example by having the owner create a read-only API token and enter it in the connector settings, outside the chat. If password authentication is all that exists, Claude states that fact and lets the owner decide. It does not work around the limitation.

**Can the connector have its own identity?** Where the platform supports it, Claude sets up a dedicated integration user or a scoped token tied to that user. The owner's own username and password, or personal OAuth session, may be the account already at hand, but cutting off access tied to it later would lock the owner out too. A dedicated user can be revoked without touching the owner's login.